A sales engineer wants advice on whether to bid for incoming jobs, and is tempted to report the precision the shop hopes to reach next year.

The capability profile, in group 7 of the onboarding interview in Anthropic's Claude for Manufacturing plugin, asks for the tightest tolerance actually demonstrated, by process. Aspirational figures are ruled out because that number is the basis for declining work. The profile also captures materials routinely run and any explicitly not run, in-house processes versus those sent outside, the size envelope (the largest thing that fits the machines), and certifications with expiry dates where relevant.

These answers feed the manufacturability check and bid/no-bid recommendation in the `customer-inquiry-intake` skill. If the group is missing, bid/no-bid degrades to a constraint-free recommendation and must say so. The interview guide calls that a real loss.